Can Claude Opus 4.6 operate a desktop on Amazon Bedrock? It isn't listed there for the computer use tool, since the beta models on that platform are just Claude Opus 4.7 and Claude Haiku 4.5. Opus 4.6 belongs to a five-model beta group with Opus 4.7, Opus 4.5, Sonnet 4.6 and Haiku 4.5. The whole group appears on Amazon Bedrock (bedrock-runtime), Claude Platform on AWS, the Claude API, Microsoft Foundry (hosted on Anthropic), and Google Cloud, whether Anthropic managed or Google managed. Each of these models needs its beta header, which for Opus 4.6 is `computer-use-2025-11-24`.